A process that historically took months shrank to weeks in regulated verticals, according to Marco Di Dio Roccazzella of JAKALA. His explanation was that most enterprise clients had built AI procurement, security review, and data governance around AWS or GCP, so reaching Claude through Bedrock or Google's Agent Platform carried those existing controls over. Client infrastructure decides which of three routes JAKALA takes: the Claude Platform directly via the API, Claude on Google Cloud Agent Platform, or Claude on Amazon Bedrock.